**Worked Example: Adding Macro Data to an Agent on viaNexus vAST**

Suppose a research team has built an agent that writes notes on listed companies, using data from the financial data marketplace viaNexus. The team later wants the notes to include macroeconomic context. The steps below show how viaNexus vAST handles that change.

**Step 1: Connect once.** The team connects its client to the vAST server through standard MCP (Model Context Protocol) protocols. The server offers six tools: `search`, `fetch`, `current_date`, `get_rule`, `create_rule` and `delete_rule`.

**Step 2: Work with company data.** The server lets agents search and fetch bundled NexusCore reference data alongside premium NexusEdge partner datasets. Its coverage includes real-time quotes, historical stock prices, financial statements, analyst forecasts, news and corporate events such as dividends, splits, spinoffs and IPOs. In this example, the team's subscription covers the stock market data that its notes need.

**Step 3: Identify the missing data.** The server also covers EIU global macroeconomic indicators. EIU is one of over 30 institutional data partners from which viaNexus says it sources data directly, a group that also includes MT Newswires, Aiera, BMLL, ExtractAlpha and IndexOne.

**Step 4: Expand the subscription.** The team opens the viaNexus console and expands its macro data subscription. Stock market and corporate event subscriptions can be expanded in the same place.

**Step 5: Leave the client alone.** No client code changes are required. viaNexus calls this a zero-redeploy dataset upgrade, since the original connection stays in use.